Bakers at a wholesale bakery consult a kitchen assistant roughly every twenty minutes, between batches. Each question travels with the same long formula book, and the Go developer notices that the book's reuse marker does not span gaps of that length.

Prompt caching on the Claude API has a TTL (time to live), the period a cached prompt lasts. In the Claude Go SDK the `CacheControl` value selects it. `anthropic.NewCacheControlEphemeralParam()` gives the default 5-minute TTL. A twenty-minute gap calls for the 1-hour TTL, written as a struct literal:

```go
System: []anthropic.TextBlockParam{{
    Text:         formulaBook,
    CacheControl: anthropic.CacheControlEphemeralParam{TTL: anthropic.CacheControlEphemeralTTLTTL1h},
}},
```

The doubled `TTLTTL` in the constant's name is correct. To check the result, read `resp.Usage.CacheCreationInputTokens` and `resp.Usage.CacheReadInputTokens` on the responses.